A pet-food company has had a homemade back-office assistant in use for months. Its staff engineer wants to know how it differs from Anthropic's reference design, and she wants to decide for herself which parts to change.

The command for her is `/review-commerce-agent`, part of commerce-builder, the Claude Code plugin in the anthropics/commerce-agents repository.

```text
/review-commerce-agent
```

It works in three stages. First it maps the agent she already runs. Next it compares that agent with the reference, row by row. Finally it converts the rows she picks, so the selection stays with her. In the plugin's recommended path, this review takes the first step for teams with an agent already running, where a new project would use `/scaffold-commerce-agent`. The review also writes what it learned to her project's `CLAUDE.md` under `## Commerce agent decision record`.